Sticky notes on a monitor are how a restaurant group's lone developer remembers when each Claude credential runs out. There is one for the menu translator, one for the review responder, and one for the supplier-email drafter, and a note has already fallen off.

Claude Platform records these dates for every Developer API key. The API keys table in the Claude Console shows each key's expiration, which is enough for a quick visual check.

For a scheduled check, the Admin API reports each key's `expires_at` on two operations: List API Keys and Retrieve API Key. A script can read the field and flag keys that end soon.

Rotating means creating a replacement key before the date arrives, because an expiration can't be changed after creation. Once a key expires, its requests return a 401 `authentication_error`, and it can't be turned back on.